**`env reads:`, `env writes:`, `state reads:` and `state writes:`**

These four lines can appear in the output of `claude plugin validate` for a Claude Code mod, a plugin whose hooks module handles events (v2.1.287 or later). `env reads:` lists the environment variables the module reads with `$.env`, and `env writes:` lists those it sets with `$.env`. `state reads:` and `state writes:` do the same for `$.state` values, naming what the module reads and what it writes. Here `$` is the mods API passed to every hook.